**Briefing: what organization Owners control in Claude Code cloud sessions**

Claude Code cloud sessions run in an Anthropic-managed environment, with each task in its own VM. This briefing summarizes the controls that Anthropic's enterprise guide to securing coding agents (November 23, 2026) lists for them, along with the limits of each.

**Availability.** A cloud sessions toggle in claude.ai admin settings decides whether the organization can use them. Local sessions work differently: the managed setting `disableDesktopLocalSessions` turns them off in the desktop app, but they can't be turned off in the terminal.

**Containment.** Owners create shared environments on the Cloud environments page, with settings that members can't change, and choose one as the organization's default environment. This is a starting point and not a lock, because developers on Anthropic-hosted environments can still create personal environments with their own settings. Locking containment means running Claude Code on infrastructure the organization operates.

**Network.** Unless configured otherwise, a session reaches Anthropic's trusted list, which covers package registries, GitHub and cloud SDKs. Owners can instead set the network access on each shared environment. That setting does not limit connector, GitHub or Anthropic API traffic.

**Reads.** The starting point is the same set of Read deny rules used for local sessions, which block reads of sensitive paths. No full lock exists for what a cloud session can read. An organization can limit the Claude GitHub App to approved repositories, which controls what sessions can clone and push. Even then, a developer can upload a local repository from the terminal.